**Is there a Claude Code plugin for TRES Finance, and what's in it?**

Yes. The TRES Finance plugin, listed in the anthropics/claude-plugins-community GitHub repository, is the official TRES Finance plugin for Claude Code. Its README describes its coverage as blockchain accounting workflows, ledger management and transaction analysis. The work is divided into skills, each kept in its own folder under `skills/`. One of them is `tres-asset-balance-validation`, which validates TRES wallet balances against DeBank, including DeFi positions. Other skill folders in the same plugin include `tres-tx-story` for transaction flow diagrams and explanations, `tres-recon-gaps` for reconciliation gap resolution and `tres-report-analyzer` for analyzing TRES report XLSX exports.